The patent world has "zero margin for error," according to one Anthropic customer, which says it therefore needs "extremely high trust in Claude to perform." Its verdict on whether that trust is met was that "Claude delivers." The speaker was Angel Wang, who serves as Partnerships Lead at the patent AI company Solve Intelligence and was quoted in Anthropic's case study of it.